**How to Apply to Become a Claude Community Ambassador**

Claude Community Ambassadors lead local Claude communities with Anthropic's support. These steps cover the route from checking eligibility to planning a first event.

1. **Check your experience.** A developer title isn't required. Anthropic does expect two things: meaningful experience with Claude Code or Claude Cowork, and a track record of community involvement.

2. **Review any other ambassador roles you hold.** Anthropic asks that its Ambassadors not also serve as an ambassador for a company whose core business competes with Anthropic's. If you can't tell whether a role of yours falls under that request, mention it in your application, and Anthropic will follow up.

3. **Complete the application.** It asks about your background, your experience, and why you want to build your local Claude Community.

4. **Wait for the review.** Anthropic reviews every application. Candidates who qualify are invited to interview in a short screening call.

5. **Sign the Ambassador Agreement.** Accepted candidates sign this agreement as they join the program.

6. **Join the private Slack.** Its members are fellow Ambassadors and the Anthropic team. Ambassadors use it to share what is working in their city and to help shape how the program grows.

7. **Start planning your first event.** This is the final step that Anthropic lists for a newly accepted Ambassador.